A colleague on leave owns a standalone Claude Design project that the team needs in Claude. Ownership can't be handed over, and nobody else can move the original individually. A teammate who can open it can move a copy instead, becoming the copy's owner and sharing it again in Claude. Timing matters, since duplication in the standalone version stops working once the original has moved. The command is "Duplicate project," found in the menu beside the project's name.